**Q: I thought the rule was never to touch `system` in a live Claude conversation. If a secret ended up in there, do I keep sending it so the thinking survives?**

No. The rule about keeping `system` and `tools` as last sent protects preserved thinking from the Claude API's prefix check, which invalidates replayed thinking when the earlier conversation changes. Safety and privacy outrank it. A secret, injected text or personal data that you must delete comes out of `system` and `tools` in running conversations too. Then delete all the thinking blocks of those conversations, both `thinking` and `redacted_thinking`, since each one can repeat the text and you cannot read or edit its contents. Setting `prefix_mismatch_behavior` to `"drop_block"` is not enough, because the blocks stay in your stored history.